Why do most ERP and data transformations stall? One vendor's answer is that nobody fully understands the systems that are being changed. This argument comes from Tessera AI, an enterprise transformation product powered by Claude, and appears in its Claude Marketplace listing as the problem its AI agents are meant to address by mapping a company's whole estate.